# Worked example: setting up a Slack channel for Claude Tag

An administrator's script prepares three Slack channels for Claude Tag through the Claude API's beta Organization endpoints. It sends the same request for each channel:

```
POST /v1/organizations/claude_tag/slack_channels
```

The request sets the channel up and returns it with its identifier. It may also carry `settings`, which are applied in the way an update to the channel applies them.

**First channel: already in use.** Claude was used in this channel before the script ran, and that first use set it up. The API returns the existing channel. The outcome would be the same had the channel been set up in claude.ai or by an earlier request, which is why the script can repeat the call.

**Second channel: archived.** Before a channel is set up, Claude's Slack app confirms three points with Slack: the channel is in the workspace, it is not archived, and it is visible to the app. This channel has been archived, so it fails the confirmation and the request returns 404.

**Third channel: refused settings.** This channel was not set up before, it passes the confirmation, and the request includes `settings` that are refused. Setting the channel up and applying `settings` are two steps, and only the second one failed. The response is the refusal, yet the channel stays set up with every setting unset. The script finds the channel's identifier in the error, under `details.slack_channel_id`.